Mateo joined a media startup as its first cloud engineer last week. The company has an Amazon Web Services account that nobody has linked to its backup platform, and he is unsure what has been connected already or what permissions the link requires.

The Eon plugin for Claude has a skill for this, called `aws-onboarding`. It guides users through connecting their AWS source accounts to the Eon platform. According to the marketplace listing, its coverage includes viewing existing connections, deploying the Eon CloudFormation stack to provision the IAM role, and registering that role.

For Mateo, viewing existing connections settles what is already linked. Deploying the Eon CloudFormation stack creates the IAM role, so the role comes from Eon's stack. Registering the role is the next step named in the listing. He begins by adding the Eon plugin from the Claude marketplace.